**Why a connector decision report may not add up**

A report on Claude Enterprise connector decisions built from the Activity Feed can overcount denials and fail to match IDs. Setting a block on requests is logged as `dismissed`, like a denial, while removing a block by itself shows as `approved` with `resolved_count` of `0`, and neither is flagged as a block change. The `mcp_server_id` refers to the requested directory connector, isn't a connector's `id`, and may be an older identifier if the decision happened in claude.ai. Both quirks come from `admin_connector_request_resolved`.